A marketing agency keeps one Claude workspace per client, and a weekly script builds a spreadsheet showing which workspace each API key belongs to. After the script moves to Claude API version `2026-10-21`, the workspace column comes out empty for every key.

In that version, API keys returned by the Admin API no longer include `workspace_id`. The value to read is `scope.workspace_id`, the `workspace_id` field inside the key's `scope` object. It holds the ID of the key's workspace, and that includes the default workspace, so a key in the default workspace has an ID there like any other.

One case has no value: a key scoped to the organization has no `scope.workspace_id`. The developer updates the script to read the nested field and to handle its absence without failing. Keys lacking it should not be filed under the default workspace, since default-workspace keys do carry the ID.